An advertiser who wants Claude to audit Bing Ads campaigns, spot search-term waste, confirm that UET (Universal Event Tracking) and conversion tracking are valid, and propose PPC changes for Search, Shopping and Performance Max can find a plugin for that work in the Claude marketplace. The plugin, built by Automations.app for Microsoft Advertising, is called Microsoft Ads Optimizer.